**Managed Agents live text previews: GA or beta? Which platforms?**

Beta. The feature is called event deltas, and it lets you render an agent's response text while the model is still generating it. It belongs to Claude Managed Agents and uses the beta header `managed-agents-2026-04-01`.

Four platforms offer it, each with beta status:

- Claude API
- Amazon Bedrock
- Claude Platform on AWS
- Claude Models on Google Cloud (Anthropic managed)

Previews also have to be requested on each stream connection, through the `event_deltas[]` query parameter.